A bootcamp instructor has run an automated review demo for his class. One student asks why some findings were dropped, and another asks what happens when the author pushes again.

The demo of the pull request review crew in anthropics/claude-quickstarts can answer both. Running `python demo.py` names an output folder, and that folder holds `report.json`, which lists every finding and why it stood or not. The instructor can open it to show the reasons.

For the second question, he passes the same folder back:

```bash
python demo.py --later FOLDER
```

This shows how the crew of Claude agents reviews a second push to the same pull request. Both commands take `--setup`, which selects a crew setup such as `cheap` or `thorough`:

```bash
python demo.py --setup cheap
```